**Q: When do I have to repeat per-call arguments on a Python SDK message thread?**

On a message thread (beta) in the Anthropic Python SDK, per-call values are the arguments you give to one call, such as a single `send()`, instead of setting them on the thread. Pass them again in these cases:

- after any failed call
- after a stream that ended early
- when you pass a resumption token
- when you disable `resumption`

Credentials and MCP servers are better set on the thread or the tool runner in the first place if you use a tool runner or might resume by hand, because a tool runner sends tool results without an earlier call's arguments.